**Two ways to tighten a subagent's web reach in Claude Managed Agents**

A developer may want one agent in a multiagent session to see fewer sites through `web_search` or `web_fetch` than the session's agent allows. One option removes specific hosts: the subagent stays under the session agent's allow list and excludes those hosts from it, which is the effect of setting `blocked_domains`. The other option keeps only an overlap: the subagent reaches hosts covered by its list and by the session agent's list alike, which is the effect of setting `allowed_domains`. Both apply to agents in `predefined_agents` of `subagents`, in the Managed Agents beta.